Two checks come before real customer traffic when a platform has split its Claude Console workspaces to offer zero data retention (ZDR) on Covered Models (Legacy ZDR). The first is on the Data retention page, where 30-day retention should be on for the "All other customers" workspace and not on for "Eligible customers." The second is a test Covered Model request sent through each of those two workspaces. To see which workspace served a test request, look at the `anthropic-workspace-id` header in the response.